**Q: Script generates the request body. Safe way to get it into `ant`?**

Capture the output in a variable first, then pass the variable as a here-string, joining the two steps with `&&`:

```sh
body=$(python3 gen.py) && ant ... <<<"$body"
```

Each part does a job. Capturing lets the generator finish before Anthropic's `ant` CLI starts, which matters because `ant` checks stdin once and waits at most 10 ms, so a direct pipe from a running command can be missed. The here-string (`<<<`, available in bash and zsh) makes the body ready at launch. The `&&` keeps `ant` from running at all when `gen.py` fails. Replace `...` with your subcommand, such as the beta command `beta:agents create`.